A developer building an internal IT helpdesk assistant on the Claude API wants one script to loop over 30 tickets, pull each from a ticketing server attached through the MCP connector, and then click through an admin console in a browser. Programmatic tool calling, the Claude Platform feature in which Claude writes code that calls tools from inside a code execution container, cannot cover either step.

Tools supplied by an MCP connector are excluded from programmatic calling. So are the computer use toolset (`computer_toolset_20260801`) and the browser use toolset (`browser_toolset_20260801`): their `allowed_callers` field, which lists who may invoke a tool, takes no value except `"direct"`. The helpdesk developer can still have Claude loop over the team's own custom tools from code, provided the request uses the code execution tool at version `code_execution_20260120` or later on a supported model.